When someone cannot install Claude for Outlook on their own, one thing to examine is whether the organization took away a permission that Microsoft grants to all users by default. Self-installation of the add-in depends on a role in Exchange Online, and that role is called My Marketplace Apps.